A security engineer archiving Claude remote session transcripts notices that the owner's email column is always empty and suspects a parsing bug. The parser is fine. The Compliance API's Retrieve remote session messages response has three top-level fields: `data` (the transcript entries), `next_page` (the token for the following page) and `session` (the session's metadata).

On this endpoint, four parts of `session` are always null: `started_by_user`, `user.email_address`, `claude_project_id` and `slack`. They appear in the response shape but carry no value here, so retrying will not fill them. For `user.email_address` and `started_by_user`, he should read the values from the remote sessions list endpoint instead and combine them with the transcript in his archive. The messages themselves come from `data`, one page at a time.